A logistics company runs a nightly job that copies its Claude Enterprise cloud session metadata into a data warehouse. One night a request for a page of 100 sessions fails with a 503 error, and the job stops. The developer had expected that a problem with one session would leave the other 99 available.

The Compliance API's remote session endpoints, `GET /v1/compliance/apps/sessions/remote` and `GET /v1/compliance/apps/sessions/remote/{session_id}/messages`, return each session's tags (labels that users set, such as a cost code) in a `tags` object. If the API can't read the tags of even one session, the whole request returns a 503 error. That is one cause of a 503 that the job should expect.

The fix is to retry the failed request with backoff, waiting longer between attempts. For a paginated listing, the job repeats the request with the same `page` token and continues once it succeeds.